Adding a group, renaming one, or changing the role attached to it is a low-stakes adjustment in Claude Enterprise. A different kind of edit shifts access for all covered members and can be reversed only by making another mass change. That riskier edit is altering a live mapping, the rule by which belonging to a group in the identity provider (IdP) grants a member a role in Claude.